With a memo due Friday, Rafael is frustrated that his study assistant comments on his draft's structure but will not fix the paragraphs. He opens `/law-student:customize` and asks to switch that restriction off.

The law-student plugin in Anthropic's claude-for-legal repository treats this request as "guardrail degradation" to be flagged. The `customize` skill calls the "no rewriting your writing" rule on `/legal-writing` and `/irac-practice` load-bearing, and gives the reason: "the value of the skill is structural feedback, not ghost-writing." If a user asks to turn the rule off, Claude is told to flag it and confirm that the user understands the plugin will not write their work for them. Rafael therefore gets that warning and a request to confirm his understanding. The plugin's README takes the same position, describing its writing feedback as feedback "that never rewrites for you."